project-artifact, Anthropic's plugin for project status pages, can publish only from an interactive Claude Code session. Headless runs, which are started with the command below, don't have the Artifact tool:

```
claude -p
```

Automation is still able to build and update the pages, but the publish step itself happens interactively.